`X-Claude-Code-Ide-Authorization` is the header in which the Claude Code CLI must present an auth token to connect to the `ide` MCP server, the local server run by the Claude Code VS Code extension. The extension generates a fresh random token on each activation and writes it to a lock file at `~/.claude/ide/<port>.lock`, where `<port>` is the server's port. Setting `CLAUDE_CONFIG_DIR` in VS Code's environment at startup moves the lock file to `$CLAUDE_CONFIG_DIR/ide/`.